# Questions About `custom_id` in Message Batches (Anthropic Rust SDK)

**What is a `custom_id`?**
It is a label that you choose for one request inside a Message Batch, the group of requests submitted together through the Claude API's Message Batches API. A value such as "request-1" is typical.

**Where do I set it in Rust?**
You set it on the `BatchCreateRequest` builder, which joins the label to that request's `BatchCreateRequestParams` (the model, messages and `max_tokens`):

```rust
let entry = BatchCreateRequest::builder()
    .custom_id("request-1")
    .params(params)
    .build();
```

**Can I skip the label and rely on the order in which I submitted requests?**
No. A batch's results arrive in any order. If you submit "Summarize Hamlet" first and "Summarize Macbeth" second, the first line that you read back may be the Macbeth summary. Code that zips the result lines against the input array can attach answers to the wrong prompts.

**Where does the label come back?**
After the batch has ended, `results` gives you its output line by line. Every line carries two fields: `custom_id`, which is your label, and `result`, which is the outcome for that request.

```rust
let batches = client.messages().batches();
let mut results = batches.results(&batch.id).await?;
while let Some(line) = results.try_next().await? {
    let id = line.custom_id;
    println!("received a result for {id}");
}
```

The loop stops once `try_next` has no further line to yield.

**How should I pick the labels?**
Choose values that lead back to your own data. A program that summarizes plays could use "hamlet" and "macbeth", then use `line.custom_id` as the key when it saves each result.